An exit code of 0 from `openshell status` proves little after installing NVIDIA OpenShell, because that command succeeds even when no gateway has been configured. The OpenShell quickstart for Claude Managed Agents therefore relies on `openshell sandbox list`. On a fresh, working install the output is "No sandboxes found." with exit code 0. What this confirms is the health of the local service responsible for creating sandboxes, known as the OpenShell gateway.